What prompts Claude to look at its saved notes first and to write down progress while it works? On the Claude API, both instructions come from text that the API itself puts into the system prompt. That text opens with "IMPORTANT: ALWAYS VIEW YOUR MEMORY DIRECTORY BEFORE DOING ANYTHING ELSE." It goes on to ask for progress notes during the task, on the grounds that a reset of the context window could happen at any moment. The condition for getting it is that the request's tools list includes the memory tool.